**Worksheet: four answers to collect before restoring self-hosted Claude Managed Agents**

After a backup is loaded, three stages stand between you and starting the old server. You swap the databases, revoke outdated credentials, and stop schedules and workflows. The swap always happens, while the work in the other two stages depends on the answers below.

**1. Which release took the backup?** ________
For 0.20.0 or later, complete the schedules-and-workflows stage. For anything earlier, skip that stage and question 4.

**2. Which vault credentials were replaced or removed since the backup?** ________
Go to each issuing service and revoke the earlier credential there. The restored database carries the secrets of backup time, and the server can use them from the moment that it starts.

**3. Was the key that signs workers' tokens replaced since the backup?** Yes / No
On yes, remove the restored key so that the server creates a fresh one at startup. On Kubernetes, connect to `<database>` as `<role>` (the names in your connection string):

```sql
DELETE FROM store_config WHERE key = 'worker_token_key';
```

On Docker Compose, work from the old Compose directory:

```bash
echo "DELETE FROM store_config WHERE key = 'worker_token_key';" \
  | docker compose exec -T postgres sh -c 'psql -U "$POSTGRES_USER" -d "$POSTGRES_DB"'
```

**4. Which dynamic workflow runs must not continue?** ________
The server picks up every run that was open when the backup was taken, so actions can happen a second time. List the runs and end the unwanted ones with `cma-server sched` while no server is running. Usage instructions are in the documentation shipped in the new release's archive.